What does a healthy reply look like when nothing in the history has been touched? The author of a chess-coaching app on Claude Sonnet 5.5 needs a control case before testing anything riskier.

With the `thinking-binding-controls-2026-08-01` beta on the Claude API, the response field to read is `input_transformations`, where dropped thinking blocks are reported. Under preserved thinking, a `thinking` block stays valid while the system prompt, tools and earlier messages match what produced it. An honest replay, with the block sent back and the history unedited, is expected to give:

```text
input_transformations: []
```

The self-test of the Python probe `drop_block_probe.py` makes this replay its second request. The empty array is only half of the evidence: it proves nothing until the third request, with the first user message edited, reports a drop. A drop on the honest replay means that something in the request path is editing the history.